Recording a shared screen, applying effects to it or running computer vision on it all require an app to handle the frames itself. For those cases, the Windows Video SDK guide in the Zoom plugin points to its advanced option, the Raw Data Pipe. When the goal is simply to have the Zoom Video SDK draw the shared screen straight into a window handle (HWND), the guide's recommended choice is the Canvas API.